**Our node isn't `Ready`, and a self-hosted Claude Managed Agents sandbox pod won't leave `Terminating` even after I killed its processes. It times out after a few minutes anyway, doesn't it?**

Not on that node. The limit of up to 6 minutes applies to a `Ready` node; when the node isn't `Ready`, the pod's code can run with no time limit. If you can't wait, power off the node's machine, and delete the node only after it's off. That stops the code, at a price. The node's other pods end too, their commands can run again, and every session on the node waits until the node is repaired or deleted. Whichever way you decide, finish by revoking and replacing the credentials that the sandbox could read.